Reviewers at a stock-photo marketplace, which handles its own safety review and storage for Claude traffic, ask why they never see the caption requests submitted in bulk each night.

The marketplace's workspace uses Enterprise Frontier Safeguards (EFS) on Claude Platform, so Anthropic Human Review, in which a small Anthropic team reviews automated safety findings, is always off. The bulk job uses the Batch API. That combination is permitted because the organization has no Legacy Zero Data Retention (ZDR) arrangement; with one, the Batch API couldn't be used while review is off.

Batches follow their own rule, though. Anthropic stores them whether Anthropic Human Review is on or off, and this includes EFS workspaces. In an EFS workspace, the organization's team can't review batch requests, which explains the missing captions.